**Q: If an acidic pI isn't unusual for a de novo binder, which charge result does binder-gauntlet say is worth attention?**

Two results, according to the binder-gauntlet back-tests page: a design that lies beyond every reference protein on the fraction of charged residues (D, E, K, R), or beyond every reference on the size of a charged surface region. Across the references, the charged fraction spans 0.13 to 0.34, the largest positive region 145 to 687 Å², and the largest negative region 172 to 582 Å². The reason given is that large charged patches are a recognised non-specificity and clearance flag for antibodies. That link is untested for the miniprotein format, so exceeding a range is a prompt to look rather than a verdict.